**Show me a working file-writing tool definition with eager streaming turned on, please.**

Here is one for the Claude API. `eager_input_streaming` sits at the top level of the tool, next to `name` and `description`, and outside `input_schema`:

```json
{
  "name": "write_file",
  "description": "Write text to a file",
  "eager_input_streaming": true,
  "input_schema": {
    "type": "object",
    "properties": {
      "path": {"type": "string"},
      "contents": {"type": "string", "description": "Full file contents"}
    },
    "required": ["path", "contents"]
  }
}
```

The `contents` parameter can be large, which is why this tool benefits: on a streamed request, fragments arrive as Claude writes them rather than after the whole file is generated. Both `path` and `contents` are required. Since the flag gives up the API's validation guarantee, use it only if your client handles invalid JSON.